`order_by=connector_name` has a restriction on the Claude API's beta Get Connector Usage endpoint (Claude Enterprise plan, `read:analytics` scope). Although `connector_name` is the default sort field, sending it explicitly returns 400 when the request also has `group_by[]` or a filter on `product`, `rbac_group_id` or `user_id`. Sending `order` without `order_by` fails the same way under those conditions. This request returns 400:

```
GET /v1/organizations/analytics/connectors?date=2026-03-02&group_by[]=user_id&order_by=connector_name
```